# Decision Guide: Reading a Round's Results in `/math-proof:siege`

From round ESC_ROUND on, the judge in the `/math-proof:siege` skill (math-proof plugin) maintains a chain: a derivation of the [GOAL] claim from PROVED ledger entries plus one missing statement not yet proved. Each round's summary applies a progress test to the last two rounds. The cases below show what the plan brief requires.

**The workers settled more of the objects, but the hard part is still open.** The missing statement has only narrowed. The result goes under Standing results, the summary's list of proved general results, and does not count as progress.

**A worker found an equivalent reformulation of the missing statement.** This is handled the same way: it is recorded under Standing results and is not progress.

**Neither of the last two rounds produced progress.** The judge writes 'main line stalled — no universal progress' and gives one line on how its sketch or decomposition differs from last round's. Opening another special case is forbidden, and so is turning to other routes for breadth. Unless the judge is due to return to a goal already proved and conclude, the wave goes to the missing statement itself. The judge's own sketch is what changes, through a different mechanism for the same statement or a different decomposition with a different missing statement.

**A result file refuted the missing statement exactly as stated.** Excluding the counterexample's class is no rescue, except where a PROVED entry already settles that class and the chain says so. The judge has two options: state a corrected missing statement and re-derive the chain in full, or record the line as dead and build the chain of the next most promising line.

**The wording changed, or the statement is newly posed.** One query in that round tries to refute it exactly as stated, by explicit construction or by deriving a known falsehood from it.